**Q: Long sessions overflow, so my code deletes the oldest messages and refreshes the system prompt each turn. How should this look on Claude Fable 5.2?**

Both habits need to change, because edits to earlier content invalidate later `thinking` blocks on Claude Fable 5.2. Code that builds its own `messages` array should keep the history append-only, meaning it adds new messages and never alters old ones:

- Freeze `system` and `tools` when the session starts.
- Trim context on the server, with compaction or context editing, instead of deleting messages yourself.
- Send mid-session instruction or tool changes as `role: "system"` messages, on the platforms that offer mid-conversation system messages.

None of this needs your attention if Claude Code, claude.ai, Claude Managed Agents or the Claude Agent SDK manages the history.